**A three-part subagent review, on demand or automatic**

A code review split into three parts and carried out by subagents can start in two ways in an example Anthropic published on April 7, 2026 in its Claude Code subagents guide. A developer can request it with a slash command. Claude can also load it unprompted when staged changes are being reviewed ahead of a commit, since the skill's description refers to that situation. The skill is named deep-review, and its command is `/deep-review`.